SEP-2133, the Final Model Context Protocol extensions proposal created 2025-01-21, does not prescribe how an MCP SDK should structure or package extensions, the optional additions that define capabilities beyond the core protocol. The maintainers of each SDK decide. They may offer extension points, build a plugin system, or use any other mechanism they see fit for the extensions they support.